One virtual machine, one task: that is how Claude Code separates the work it does in the cloud. The machine is not kept for anything beyond the task it was created for, and it carries security controls, among them protected handling of credentials and restrictions on network access. This complete isolation applies to every task run in a Claude Code cloud session.